Fetch a list of projects, loop over it to get each status, and call an alert tool only if one is overdue. In Python that is a chained call, a loop and a conditional, with no need for a series of model round trips. Claude is trained on large amounts of code, so presenting tools as callable Python functions lets it compose them this way. The Claude API feature that does so, on supported models such as Claude Sonnet 5.5, is programmatic tool calling.